**How can I tell when an agent needs my permission for a tool call while I'm watching a session in the self-hosted Claude Managed Agents console?**

Look at the tool call's card on the session's page. When a tool call waits for you, its card shows two choices, **Approve** and **Deny**.

The session's badge changes too, though its wording doesn't mention approval: while a tool call waits for you, the badge says **Idle**. So if you sent a message and the badge now reads **Idle**, check the tool call cards on the page. A card showing **Approve** and **Deny** means the call is waiting on your decision.